A compliance attorney at a print shop chain suspects the company now uses AI in ways its written rules never mentioned. His team hasn't been saving its reviews in any one place, and he wonders whether a tool can still help.

Partly. In the ai-governance-legal plugin from Anthropic's claude-for-legal repository, the /policy-monitor skill crawls the folder of saved AIAs (AI impact assessments), triage results and vendor AI reviews to detect when practice has drifted ahead of the written AI policy. The folder location is collected in Part 6 of the cold-start-interview skill. If outputs aren't saved anywhere yet, policy-monitor still works in direct-query mode, where he asks something like "we want to start doing X, does our AI policy cover it?" The crawl sweep, though, has nothing to scan until his team starts saving outputs.